`agent-memory-2026-07-22` is the beta header value for memory store endpoints in Claude Managed Agents, where a memory store is persistent memory that survives across sessions.

```
anthropic-beta: agent-memory-2026-07-22
```

It replaces `managed-agents-2026-04-01` on these requests and is not added alongside it: a memory store request carrying both returns a 400. The Python and TypeScript SDKs set the header automatically for `client.beta.memory_stores.*` calls.